**Q: For the Claude Gateway Terraform example on Cloud Run, is the binary in the image just the public Claude Code release?**

Yes. The public Claude Code linux-x64 release binary includes the `gateway` subcommand. In the anthropics/claude-code example, you download it from `examples/gateway/gcp/terraform/` into `../claude`, because the Dockerfile picks it up at `gcp/claude`. The version comes from `/latest`, and the sha256 is checked against the release's `manifest.json`, with the file deleted on a mismatch:

```bash
BASE="https://downloads.claude.ai/claude-code-releases"
VERSION="$(curl -fsSL --proto '=https' "${BASE}/latest")"
curl -fL --proto '=https' --proto-redir '=https' -o ../claude \
  "${BASE}/${VERSION}/linux-x64/claude"
WANT="$(curl -fsSL --proto '=https' "${BASE}/${VERSION}/manifest.json" \
 | tr -d '[:space:]' | grep -oE '"linux-x64"[^}]*' | grep -oE '[a-f0-9]{64}' | head -1)"
[ "$(openssl dgst -sha256 ../claude | awk '{print $NF}')" = "${WANT}" ] \
  && echo "sha256 OK" || { echo "checksum mismatch" >&2; rm -f ../claude; }
```

The script `../setup.sh` automates the same download-and-verify in its §3.